# Design note: a long-running Claude agent that discovers tools as it works

**Context.** The agent uses the Messages API with `claude-sonnet-5-6` on the Claude API and learns about new tools during a session. Rewriting the `tools` array for each discovery would invalidate the prompt cache for the entire conversation, because `tools` leads the cached prefix.

**Decision.** New tools are defined by value, in `tool_addition` blocks within appended `role: "system"` messages. This is a beta capability enabled by the `inline-tools-2026-09-15` header. Everything sent earlier, `tools` included, is left as it was, so the cached prefix is reused and only the new message counts as fresh input. The guarantee fails in one case, a `tools` array made up entirely of deferred tools (`defer_loading: true`), so the agent always keeps a non-deferred entry there.

**Cache breakpoints.** An inline tool may be marked with `cache_control` on the `tool_addition` block or inside the definition. Marking both is not allowed. Each mark counts against the request's breakpoint limit, and deferred definitions cannot carry one.

**Header tracking.** Dated tool types retain their own beta headers. When the agent defines a server tool that needs such a header, the session records it and includes it on all subsequent requests.

**Capacity.** The session tracks four quantities, since exceeding any of them returns a 400 error with `error.details.error_code` set to `available_tools_limit_exceeded`.

| Quantity | Maximum |
| --- | --- |
| Deferred tools available after any message | 10,000 |
| Tools defined after the first user message and available after any message | 10,000 |
| Total size of definitions sent after the first user message and still available after any message | 4 MB (4,194,304 bytes) |
| Rendered tool text | 4 MB (4,194,304 bytes) |